# Ticket: accept or reject the Claude ID token

**Feature:** Sign in with Claude (Beta Service; endpoints, parameters and behavior can change)

**Why this ticket exists.** Our callback handler now receives an ID token, which is a JWT of claims about the user, signed by Anthropic. Checking that token falls to us, and Anthropic's code examples for the flow don't include the step. No claim may be used until this work is done.

**Scope.** Verify the signature with a JWT library, then enforce four claim rules.

**Library inputs**

- Keys: take Anthropic's public keys from the `jwks_uri` listed in the discovery document.
- Algorithm: allow a single one, the algorithm that our app uses. We haven't switched the app to RS256, so the answer is ES256. Copying every algorithm from the discovery document into the allow list fails review.

**Acceptance criteria**

| Claim | Token is accepted only if | Who checks |
|---|---|---|
| `iss` | It equals `https://identity.anthropic.com/users` | Library, given the expected value |
| `aud` | It equals our client ID | Library, given the expected value |
| `exp` | It lies in the future | Most libraries, by default |
| `nonce` | It equals the `nonce` that we saved at the start of this sign-in | Our own code |

One failing row rejects the whole token.

**Notes for the implementer.** Many JWT libraries ignore `iss` and `aud` unless the caller supplies what to expect, so the verification call must receive both values explicitly. The signature and `exp` are usually handled without extra settings, but confirm that for the library you pick. Write the `nonce` comparison by hand after the library returns the claims.